**Quick check: I use both the Claude SDK and the CLI. Does each need its own key configuration, and does the variable name matter?**

One variable serves both, and the name does matter. The Claude SDK and the CLI automatically read the environment variable called `ANTHROPIC_API_KEY` to get your Developer API key, the secret created in the Claude Console that lets code call the Claude API. Set it under exactly that name:

```bash
export ANTHROPIC_API_KEY="sk-ant-..."
```

From that shell, both tools pick the key up on their own. The `export` lasts for the current shell session only, so a different session needs the variable set too.